**Q: Our standards live in a wiki and in a few senior engineers' heads. Why would turning them into skills for Claude Code change anything?**

A skill takes institutional knowledge, meaning the rules and conventions your organization has built up, and makes it operational while Claude writes code. In Agent Skills terms, it is a folder with a SKILL.md file of instructions. The instructions are explicit, so the rule is written down instead of remembered. They are version controlled. They are applied broadly, to everyone who receives the skill through the repo or a plugin. They are updated centrally, so a policy change means editing one skill. The control remains advisory: Claude becomes likely to follow the policy, but no session is forced to comply.